A `thinking_delta` event, together with a `signature_delta` event, is how thinking output is streamed by the Claude Messages API. Thinking is one of the content types a streamed message can hold, next to `text` and `tool_use` blocks. When recovering from an interrupted stream, remember that a `thinking` block cannot be partially recovered; streaming resumes from the most recent text block.